**`Refusing to execute batch script` on Windows**

`Refusing to execute batch script` is the opening of a `CLIConnectionError` message from the Python Claude Agent SDK on Windows. Connecting fails this way when the path that the SDK uses for the Claude Code CLI is a `.bat` or `.cmd` batch script. That includes the `claude.cmd` shim, the small wrapper script an npm install creates. The message quotes the offending path:

```
Refusing to execute batch script 'C:\\Users\\you\\AppData\\Roaming\\npm\\claude.cmd'
```

The check applies from `claude-agent-sdk` 0.2.124 onward.